# Annotated Listing: A `clients.ts` Module with a Traced and an Untraced Anthropic Client

A TypeScript service can keep more than one Anthropic client, each with its own OpenTelemetry behavior. This module exports one client for user-facing requests, which the team wants in its traces, and another for a frequent background job, which it wants left out.

```typescript
import Anthropic from "@anthropic-ai/sdk";
import { provider } from "./tracing"; // a TracerProvider from @opentelemetry/sdk-trace

export const client = new Anthropic({
  openTelemetry: {                        // (1)
    tracerProvider: provider,             // (2)
    traces: { contentMode: "content" },   // (3)
  },
});

export const quietClient = new Anthropic({ openTelemetry: false }); // (4)
```

**(1)** On the constructor, `openTelemetry` configures the client itself. Its value is either an object, as here, or `false`.

**(2)** The `tracerProvider` field hands a specific tracer provider, the OpenTelemetry object that supplies tracers, straight to this client.

**(3)** The tracing content mode lives one level deeper than the provider. Its full path is `openTelemetry.traces.contentMode`, so `contentMode` goes inside the `traces` object and not beside `tracerProvider`.

**(4)** Setting the option to `false` switches OpenTelemetry tracing off for `quietClient`. The background job imports this client.

The same option name has a second home that this module does not use. An individual call accepts request options, and `openTelemetry` there carries settings for that call alone, such as `conversationId`. A useful way to read unfamiliar code is to check where the option appears: inside `new Anthropic({...})` it describes the client, and in a call's request options it describes one request.